**Q: Windows. Claude Desktop on third-party (3P) ignores my `HKCU` policy and says the managed configuration is invalid or absent, but `reg query` shows a value under `HKLM`. Why?**

Claude Desktop on 3P ignores configuration in `HKCU\SOFTWARE\Policies\Claude` when machine policy is also present under `HKLM\SOFTWARE\Policies\Claude`.

Check the type of that `HKLM` value. A `REG_EXPAND_SZ` value there counts as machine policy even though the app can't read it. That explains both of your symptoms: the value's presence makes the app ignore `HKCU`, and because the value is unreadable, the app reports the managed configuration as invalid or absent while `reg query` still lists it. This is a common cause of the standard claude.ai sign-in screen appearing instead of the home screen.